**I created a Claude Tag Bundle credential and got a success response, so the token must be valid. Can I also read it back to double-check?**

A success response says nothing about validity. The Claude API's beta Create Bundle Credential endpoint stores the secret without trying it against the outside service, so a mistyped or expired token is not caught that way.

Reading it back is not possible either, because no API response contains the secret. That covers header values on `bearer` credentials, both the username and the password on `basic` credentials, the `key` of a Google Cloud service account, and the RSA `private_key` of an `oauth2_jwt_bearer` credential. Check the value before you send it.